**Q: Overnight research loop on Claude Platform, nobody watching. Can the model itself keep track of how many tokens it has left?**

Yes, with a task budget. This is one token allowance shared by every request in the agent loop, and the model sees it counting down. Unattended loops like yours are what it suits.

Leave enough room. A budget that is too tight can make the model stop early or scale the task down, so set it above what healthy runs need and check quality on your eval. A task budget is also a signal, meaning a count that the model can pace itself to and that nothing enforces. Signals work best alongside an enforced stop, such as a cap on calls or a task timeout in your code.